A founder of a small company has started hiring and keeps all her applicants in Ashby, an applicant tracking system (ATS). She already uses Claude for other work and wonders whether she can bring her hiring records into those conversations instead of copying details back and forth.

The Claude marketplace lists a plugin for this, named Ashby, at claude.com/marketplace/plugins/ashby. Its tagline is "Search, analyze, and act on your recruiting data." The plugin connects Ashby to Claude, so that a user can work with ATS data from inside a conversation.

To begin, she opens the listing and selects "Add to Claude," which opens in a new tab. The listing says that the connection reaches live recruiting data through secure user-level OAuth.